An e-commerce search team deploys one Python codebase to Azure VMs, Functions and AKS. To get the token used for Claude API access, it maintains branching code that picks a token URL per platform, even though the app already depends on the Azure Identity client library.

That library can replace the branches. Workload Identity Federation needs a Microsoft Entra token to exchange for an Anthropic access token, and `DefaultAzureCredential` can supply it with the scope `api://<APP_ID>/.default`. Here `<APP_ID>` is the client ID of the app registration that represents the Claude API audience.

The team then supplies that token through the Anthropic Python SDK's `identity_token_provider` option, as a function returning the token string. The Azure Identity library chooses the correct endpoint on every Azure platform, and that includes AKS with Entra Workload Identity.